Marek has a Windows C++ app that works with Zoom meetings, and he holds a pointer to the meeting service. Now he wants to add typed messages, but he can't see where the object for that comes from.

In the Zoom Meeting SDK for Windows, the app asks the meeting service for it. Calling `GetMeetingChatController()` on `IMeetingService` returns an `IMeetingChatController`, the interface for meeting chat. The chat example in the Zoom plugin for Claude (anthropics/knowledge-work-plugins) stores the result in a global and stops if it is null:

```cpp
IMeetingChatController* g_chatController = nullptr;

void initializeChat(IMeetingService* meetingService) {
    g_chatController = meetingService->GetMeetingChatController();
    if (!g_chatController) {
        std::cerr << "Failed to get chat controller" << std::endl;
        return;
    }
}
```

Registering a listener and sending messages both go through this pointer, so Marek fetches it first.